Marcus, a freelance bookkeeper on the Pro plan, is following written steps to update an expense summary he made in Claude Cowork in the spring of 2026. His screen doesn't quite match the instructions, and the "Chat" and "Cowork" options he remembers in the message box are gone.

Those missing options tell him what happened. When the Claude message box no longer shows "Chat" and "Cowork," the account has the new Claude experience, which combines chat and Cowork. It is rolling out to Pro, Max, and Ultra plans, and on Team and Enterprise plans it is available where **Chat and Cowork unified** is turned on. His summary is a live artifact, meaning one made in Cowork before August 19, 2026, and in the new experience some steps for working with live artifacts may look different from the written ones.